Two days of pure thought work, spent on a design spec and a technical spec with no code written, went into the third-place project of Anthropic's Built with Opus 4.7 Claude Code hackathon. Its builder said, "Those two days of spec felt slow at the time, there's real pressure in a hackathon to start shipping immediately, but they were what let the rest of the week move fast." She was Paula Vásquez-Henríquez, a computer science teacher in Concepción, Chile, and the project was Maieutic, her IDE for programming students, built under her own philosophy of specifying before building.